"This task involves multistep reasoning. Think carefully before responding." is an example of targeted guidance for Claude Opus 4.7, and it is a fallback. It is intended for cases where latency requirements keep the model at a low token-spending level yet complex problems are getting shallow treatment. Where latency allows, prompting around the weakness is not the recommended route. The better fix is to move Claude Opus 4.7 to a higher level of the effort parameter, set through `output_config.effort` in the Messages API.